**Who opens the replacement thread after a Claude API refusal?**

Once a turn in a threaded conversation is refused (`stop_reason: "refusal"`), the conversation should carry on in a different thread. Code that manages Claude API message threads by hand has to begin that thread on its own. Before doing so, it should consider what was refused, because a declined summary is exempt from the move. The tool that starts the new thread automatically is the SDK's thread helper.